# Annotated script: a preflight linter for custom tool declarations

A worker in a Claude Managed Agents self-hosted sandbox (beta, header `managed-agents-2026-04-01`) can serve an internal MCP server's tools as custom tools, which your code runs for an agent such as one on `claude-opus-5-6`. The SDK's client-side MCP helpers carry over the server's names and descriptions as they are, and most schemas pass through unchanged. Where a declaration breaks an API rule, you rename, trim, or inline it. This Python check flags candidates.

```python
import re

def walk(node):
    if isinstance(node, dict):
        yield node
        for value in node.values():
            yield from walk(value)
    elif isinstance(node, list):
        for item in node:
            yield from walk(item)

def lint(tool):
    name, schema = tool["name"], tool["input_schema"]
    if not re.fullmatch(r"[A-Za-z0-9_-]{1,128}", name):
        yield "bad name"
    if name in {"bash", "read"} or name.startswith(("mcp__", "ant__")):
        yield "reserved name"
    if {"oneOf", "anyOf", "allOf"} & schema.keys():
        yield "top-level combinator"
    if any("$ref" in node for node in walk(schema)):
        yield "reference keyword"
    for prop in schema.get("properties", {}):
        if not re.fullmatch(r"[A-Za-z0-9_.-]{1,64}", prop):
            yield f"bad property {prop}"
```

**Names.** A tool name takes 1–128 letters, digits, underscores, and hyphens, and must be unique within the agent. It cannot match a built-in tool or begin with `mcp__` or `ant__`. The script's set holds only two built-in names, and uniqueness needs a separate check across the list.

**Schemas.** Keywords that MCP servers commonly emit, such as `additionalProperties` and `title`, are accepted. Reference keywords such as `$ref` fail at any depth, while `oneOf`, `anyOf`, and `allOf` fail at the top level.

**Properties.** Dots are allowed here, unlike in tool names, and the ceiling is 64 characters. The script inspects only top-level properties.

**Count.** Check the whole `tools` array too. Its limit is 256 entries, with one per wrapped tool and one more for the built-in toolset.